Two colleagues building a weather-alert summarizer share a cURL snippet for Claude Platform on AWS, the Anthropic-operated service accessed through an AWS account. One signs in through company SSO. The other uses a long-term IAM user's credentials. They disagree about whether one header line belongs in the snippet.

The line is `x-amz-security-token`, and the answer depends on the credential type:

- **Temporary credentials**, such as IAM roles, SSO or STS, require the header in cURL requests.
- **Long-term IAM user credentials** do not, and the header is omitted.

The SSO user keeps the line and the IAM user removes it. For the production service, they can skip the decision by using an SDK client, which handles the header automatically based on the credential source. In Python that is the beta `AnthropicAWS` client:

```python
from anthropic import AnthropicAWS

client = AnthropicAWS()
```